Guaranteeing that native resources are released means covering two cases in a C++/CLI wrapper: the C# caller disposes of the object, or it never does. In the first case, `Dispose()` or a `using` statement runs the member written with a tilde; in the second, the .NET garbage collector runs the member written with an exclamation mark. These are the destructor `~ClassName()` and the finalizer `!ClassName()` of a `ref class`, which the Zoom plugin's Windows Video SDK guide combines in its IDisposable pattern, as `~ManagedWrapper()` and `!ManagedWrapper()`.